Regulatory complexity, as faced by the government and by industry, was the problem one of three Y Combinator startups was attacking with Claude Code when Anthropic profiled them on November 17, 2025. The other two, HumanLayer (F24) and Ambral (W25), worked on AI engineering tooling and account management. The company taking on regulation was Vulcan Technologies, a member of the S25 batch.